**On Security posture in the Compliance API, I figure a 403 costs quota like elsewhere and a 404 is harmless. Right?**

You have them reversed. Security posture checks the key's scope before it applies the rate limit, so a 403 for a missing scope uses no quota, unlike on other Compliance API endpoints, where it costs one unit. A 404 counts against two limits, the shared limit of 600 requests per minute and the endpoint's own lower limit, in these cases:

- Security posture isn't available to the requested organization.
- The Security posture page has been turned off for that organization.
- The endpoint doesn't serve that organization.

Repeatedly requesting an organization in one of those states therefore reduces what is left in both budgets.